The owner of a neighborhood bakery collects quotes for a pre-order app and finds that every development team wants a five-figure sum and months of work. She wants to know if a cheaper and faster route exists.

Her quotes match the range in Anthropic's case study on Vibecode, which says traditional mobile apps typically cost $10,000 to $50,000 or more and take months with development teams. Vibecode is a platform where people build apps from their phone by talking with Claude instead of writing code.

The case study reports two results. With Claude, Vibecode reduced average app development cost from $50,000 to $100. It also compressed the time from idea to App Store publication from months to under one hour. Both figures are the case study's claims, and the cost figure is an average.